**I told Claude "from now on" to answer in tables, and it did. Then I opened a new chat with memory off and got ordinary paragraphs. Is something broken?**

Nothing is broken. An instruction typed into a Claude chat, such as "From now on, any answer you give me should be in the form of a table," should be followed within that chat. The words "from now on" don't make it global, though. A new chat started with memory turned off is empty, with none of your earlier messages in it, so the instruction likely does not carry over. If you want tables in every chat, add the rule as a standing instruction in Claude's Settings instead of typing it into one conversation.